An engineer on a chess-coaching site caps how much Claude reasons before explaining a move by giving it a fixed number of tokens. She moves the site to Claude Opus 4.8, and the Claude API answers with a 400.

Her cap is the `budget_tokens` field, which is rejected on Claude Opus 5.6, Claude Sonnet 5.6, Claude Opus 5.5, Claude Opus 5, Claude Fable 5/5.1/5.2, Claude Opus 4.8 and Claude Opus 4.7. On these models she drops the field and turns on adaptive thinking:

```json
{"thinking": {"type": "adaptive"}}
```

If part of the site stays on an older model that still takes `budget_tokens`, a separate rule applies there. The budget must be strictly less than `max_tokens`. A `budget_tokens` value equal to or greater than `max_tokens` returns a 400 as well.